The Adjudicate stage of the fraud-detection skill in Anthropic's Claude for Healthcare plugin has limited powers. Its LLM judge may dismiss or downgrade a finding from the deterministic detectors, but it may never add a finding or change a dollar amount. A dollar audit, written "$-audit" in the pipeline description, checks that post-adjudication exposure is always less than or equal to the tier-1 floor, so the exposure figure cannot rise above that floor as a result of model review.